Twenty-five people at a software company share one task board in Notion, where moving a task to "ready to start" launches a Claude session. The operations lead notices that starting the work is the easy part. Her harder question is who gets pulled in, and when.

Eric Liu, a product manager at Notion, raised this same question in a Q&A with Anthropic about External Agents, the Notion feature built on Claude Managed Agents: when 20 or 30 people work on the same shared task board, how do you make sure the right person is brought in at the right point? His position is that solving the automated workflow also means solving the permissions and collaboration problems. "Those go hand in hand," he said. Notion's agents accordingly start private and offer separate chat, trigger and edit permissions.